**Does the Claude Academy course for scientists leave me with anything I can keep using, or is it all theory?**

You build three things during AI Fluency for Scientists (beta). One is a workspace in which Claude already knows your research, which saves you from explaining your work again and again. Another is an agent that looks for new papers in your field and sends you a report every week. The last is a benchmark made of five tasks, which shows you whether a newly released model handles your work better. Most of the course's lessons are hands-on exercises in Claude.